Claude accepts requests for professional spreadsheet elements when it builds a tracker. A user can ask for working formulas, color-coded cells, clear sections, frozen headers and sortable columns. The prompt can also specify a visual style for typography and color. One example request asks for an editorial, refined look with modern professionalism, as if a boutique design studio had created a data visualization piece.